Deciding how long conversations and tool outputs remain on your machines is your task when you self-host sandboxes for Claude Managed Agents (beta). After delivery to the worker, Anthropic can't see how that content is handled and can't enforce a retention rule on it in your environment. The content has by then moved outside Anthropic's data lifecycle controls, which leaves retention, redaction and deletion with you.